**Every deny costs some capability**

Each restriction added to Claude Code's settings takes something away from what the agent can do, and how far to go depends on how a repository's data is classified. Copying someone else's locked-down configuration unchanged is therefore not the advice; adapting it is. Teams doing that tailoring can look up any key, managed-only keys included, at code.claude.com/docs/en/settings. This caution accompanies the regulated-enterprise managed settings example in Anthropic's "The AI-native SDLC playbook", which presents that example as a place to begin.